A risk analyst at a multi-asset fund wants to see how much movement option markets are pricing in for three holdings: a currency pair, a stock index and a futures position. He needs to know whether one tool serves all three and how to identify each instrument.

LSEG's LFA MCP Server has two volatility surface tools, which the LSEG Financial Analytics Plugin groups under `~~volatility`. For the currency pair there is `fx_vol_surface`, which generates FX volatility surfaces using the SABR model and returns a surface across tenors and delta strikes. For the other two there is `equity_vol_surface`, which gives equity implied volatility surfaces. Its identifier depends on the instrument: equities and indices are supported via RIC, and futures via RICROOT. He therefore uses a RIC for the index and a RICROOT for the futures.